What the inference credential actually is varies with the inference provider of your self-hosted Claude Managed Agents server. The term covers whichever secret authenticates the server's model calls. With the Claude API, which is the default provider, it can be a Claude API key. Where model calls go to a cloud provider, it can be that provider's credential. For your own model gateway, it can be the token that the gateway accepts. These three are examples, and in each case the server holds the credential.